The `Content-Disposition` header on a plugin archive download from the Claude Enterprise Plugins API (`GET /v1/organizations/plugins/{plugin_id}/versions/{version}/content`) suggests a file name derived from the plugin's name. That name is not unique, so it is a poor choice for saved files. Name each archive by its plugin ID and version ID instead, for example `plugin_01Hq3vX8kZcN2mB7pR4tY9wL_pluginver_01Km7tL4pR9xF5sU2zV3jP6q.zip`.